Corporate training sessions at one firm run through an in-house Windows app, and its maintainer has the group rooms created. Now John must go to one team and Jane to the other, and then the rooms must open. He is unsure which objects each step needs.

The Zoom plugin's workflow example for the Zoom Windows Meeting SDK, in anthropics/knowledge-work-plugins, handles this in `OnRoomsCreated`:

```cpp
void OnRoomsCreated(IBOCreator* creator, IBOData* data, IBOAdmin* admin) {
    // Step 4: Assign users
    PreassignUser(creator, data, L"John", L"Team Alpha");
    PreassignUser(creator, data, L"Jane", L"Team Beta");
    
    // Step 5: Start rooms
    StartBreakoutRooms(admin);
}
```

The helper `PreassignUser(creator, data, userName, roomName)` takes two role interfaces: Creator (`IBOCreator`), which can preassign users, and Data (`IBOData`), which reads room info, assignments and names. `StartBreakoutRooms(admin)` takes the Admin interface, `IBOAdmin`. The handler therefore receives all three, which matches a host's typical combination of Creator, Admin and Data.